Three inputs determine the cost of equity in Anthropic's initiating-coverage skill (equity-research plugin, anthropics/financial-services). One is an equity risk premium of 5-6%, the historical average. Another is beta, either the company's own from Bloomberg/FactSet or a peer average. The third is the current 10-year Treasury yield as the risk-free rate, to be checked each time, with 4.0-4.5% as of late 2024 given as an example. Task 3 combines them, as in its illustration `Cost of Equity = 4.2% + 1.3 × 5.5% = 11.35%`, by adding beta times the premium to the risk-free rate, the capital asset pricing model (CAPM).